# Decision guide: should a gateway reject bad MCP headers, or pass them on?

This guide is for operators of a proxy, gateway or load balancer (an *intermediary*) in front of a Model Context Protocol (MCP) server that uses the Streamable HTTP transport. It applies SEP-2243, the HTTP header standardization proposal created on 2026-02-04 and now Final, which copies fields such as the tool name from the JSON-RPC body into headers.

**Is the gateway obliged to reject?** No. For malformed Base64 header values, and for headers that are missing although the body has a value, the obligation falls on the server. The server MUST answer with HTTP 400 and the `HeaderMismatch` error code, while an intermediary MAY reject with a 400 status code. Forwarding these requests and rejecting them both conform.

**Case: invalid characters in an encoded value.** A header value such as `=?base64?SGVs!!!bG8=?=` carries the Base64 prefix and suffix but has illegal characters between them. The gateway may return 400. If it forwards the request, the server has to refuse it.

**Case: a standard header was left out.** A `tools/call` request whose body contains `"params": {"name": "foo"}` arrives without `Mcp-Name`. The same split applies: optional 400 at the gateway, mandatory 400 plus error code at the server.

**Which error code does the server send?** `HeaderMismatch` is `-32001` in the text of SEP-2243 and `-32020` in the current specification. The rule for intermediaries in these cases names only the 400 status code.

**Which text should gateway rules be written from?** Use the current MCP specification. SEP-2243 is preserved to record what was accepted, and it is no longer the authoritative statement of the requirements.